To see from the command line which remote MCP servers a Claude Enterprise organization has added for its members, an administrator can run:

```bash
curl https://api.anthropic.com/v1/organizations/connectors \
    -H 'anthropic-version: 2026-10-21' \
    -H 'anthropic-beta: ce-connectors-2026-09-16' \
    -H "Authorization: Bearer $ANTHROPIC_API_KEY"
```

The key must be an Admin API key with `read:connectors` or `read:org_audit`, or a Compliance Access Key with `read:compliance_org_data`, a scope accepted only while the Compliance API is enabled. Claude Console organizations and organizations with HIPAA readiness enabled lack access. The request goes to List Connectors, an endpoint of the Claude API's beta Connectors API.